Archiving an agent with ArchiveAgent has three effects in the Claude Managed Agents beta. The agent, a saved configuration that sessions are created from, becomes read-only. Sessions that already use it continue. New sessions can no longer reference it.

```
POST /v1/agents/agent_abc123/archive
anthropic-beta: managed-agents-2026-04-01
```

The change is permanent: archived is the terminal state for an agent, and the API has no unarchive operation. Agents also have no delete endpoint.